**How to run a first test of a Zoom Cobrowse SDK integration**

The Zoom Cobrowse SDK lets a support agent view a customer's browser. The get-started guide in the Zoom plugin (anthropics/knowledge-work-plugins) tests it with two roles: the customer, whose website integrates the SDK, and the agent, who works in an embedded iframe.

1. Open two browsers, or one incognito window and one normal window. Load the customer page in one and the agent page in the other.
2. On the customer page, click "Start Support Session". Zoom generates a 6-digit PIN and displays it to the customer. In real use, the customer shares this PIN with the agent.
3. On the agent page, type the PIN into the iframe.
4. Confirm that the agent sees the customer's browser and that both sides show "Connected".
5. Check data masking, which hides sensitive fields from agents. Masked fields should appear to the agent as asterisks. Masking is configured through `piiMask`:

```javascript
const settings = {
  piiMask: {
    maskType: 'custom_input',
    maskCssSelectors: '.sensitive-field, #ssn, #credit-card',
    maskHTMLAttributes: 'data-sensitive=true'
  }
};
```

6. Finish by clicking "End Session", which either side can do.

When a step fails, the guide pairs each symptom with a check. An SDK that doesn't load calls for verifying the SDK Key in the CDN URL. A missing PIN calls for looking at the browser console for errors. If the agent can't connect, confirm that the PIN is correct and the session is still active. If the connection fails, check that HTTPS is in use, or a loopback host during development.